**When doing retrieval with Voyage, do the corpus and the search question get embedded with different settings?**

They do, in one argument. The retrieval example in the Claude Cookbooks embeddings guide uses the same model, `voyage-2`, for both, but sets `input_type` to `"document"` for the corpus and `"query"` for the search query:

```python
import voyageai

vo = voyageai.Client()

doc_embds = vo.embed(
    documents, model="voyage-2", input_type="document"
).embeddings

query_embd = vo.embed(
    [query], model="voyage-2", input_type="query"
).embeddings[0]
```

Here `documents` is a list of strings and `query` is one string. The query is wrapped in a list, and `.embeddings[0]` takes its single vector. When `input_type` is specified, Voyage prepends a special prompt to the text, and the guide recommends specifying it for retrieval and search use cases.